**Q: A colleague told me Claude Code built Datadog a Kafka-like system in days, but that getting it into production was a much longer story. True?**

Your colleague has it right. The system is Helix, a Kafka-comparable streaming service, and Claude Code did most of the construction with one human steering it. Sesh Nalla, Datadog's VP of engineering, said: "To our disbelief, in a few days we had a fully functional Kafka comparable system." He added that when Datadog started shadowing it, the team saw opportunities where it could be 2x to 5x cheaper. Operational hardening, however, took more time and more than one person, and Helix was still rolling out as of the claude.com article dated July 21, 2026.